Section 10.14, Abbreviations, is one of the protocol parts that Claude writes during Step 4 (`04-protocol-operations`) of the clinical-trial-protocol skill in Anthropic's anthropics/healthcare GitHub repository. The skill allots it about 30 lines and asks for a comprehensive list, in alphabetical order, of all abbreviations used in the protocol. Each entry follows this format:

```
Abbreviation | Full Term
```

The skill supplies its own list of abbreviations, but only as an example. The final list must be specific to the protocol being drafted.